Adaptive thinking in the Claude API doesn't require each assistant message in `messages` to contain a thinking block, the block type that holds Claude's reasoning. An assistant message without one is valid. This extends to history generated elsewhere, whether by a model that didn't think or under a setting in which no thinking took place.